**Q: I'm new to the Claude API. Can a cheaper model do most of a job and ask a smarter one for help only when it's stuck?**

Yes, that's what the advisor tool does (a beta, enabled with `advisor-tool-2026-03-01`). The cheaper model acts as the driver and does the legwork. A more capable model, the advisor, stays on call, and the driver consults it when it can't confidently complete a task. With Opus as the advisor, you pay Opus rates only on the turns that need high intelligence. An insurance agent where most claims are routine and a few need real judgment is a typical fit. One caution: a driver may settle borderline cases by itself without asking, so the pattern works best with a cheap signal, such as a payout threshold, gating the consult.